Dozens of transaction labels sit in a DeFi protocol's books, and its finance lead dreads being asked about each label one at a time.

In the TRES Finance plugin for Claude Code, the `tres-erp-rule-suggestions` skill settles the income/expense strategy by asking about groups of tags, the labels on transactions, so that the questions stay efficient. In Step 4, before any ERP rule is proposed, Claude asks questions such as:

- "These deposit tags — each maps to its product liability account?"
- "These clearing tags (SWAP, BRIDGE, INTERNAL TRANSFER) — all to Swap Clearing?"
- "These expense tags — I see matching accounts in the CoA, confirm?"

CoA is the chart of accounts. When a tag has no obvious account match, the skill has Claude flag it for clarification, so the finance lead decides where those transactions belong.